**Calls still run unapproved after the agent was updated**

Four questions narrow this down for Claude Managed Agents, in beta on Amazon Bedrock. Did the session exist before the update? Does the request that starts it name an older agent version? Does it override the agent's tools? Was it started from a coordinator, an agent that lists other agents, which doesn't yet name the new version? A yes to any of these means the agent's switch to `always_ask` has not reached that session.